A red box at 0% OEE (overall equipment effectiveness) tells a production meeting that a machine has broken down, even when the only problem is a missing export row. A map that appears live can likewise mislead when its figures are a day old. Both errors are among those that the floor view, the schematic in the daily-production-report skill of Anthropic's Claude for Manufacturing plugin, exists to prevent: machines lacking data are grey and never 0%, and the map states that it is not live.